An engineering manager, Rashid, is told that an automated review asked for two people to approve a risky change. He asks whether the author could shrink that number by pushing more commits.

Under the pull request review crew from anthropics/claude-quickstarts, an ordinary later push never lowers how many people must approve. The rule exists so that a push cannot undo a count that an earlier review asked for, and Rashid's two approvals stay required.

A force push is different, because it starts the count again. The crew's CI README warns that an author who force-pushes can have the changes reviewed afresh until a run comes back clean. It adds that the crew's hard gate, a setup in which `gate.yml` acts with your own App, does not close that gap either.